So that a generated visual looks like the company's own work rather than a template, Claude can build from a team's actual components. The team supplies one or more design systems through raw uploads, design files, its local codebase, or a GitHub repo. Before showing anything, Claude compares what it made with the imported system and corrects it. This import-and-check workflow is part of Anthropic's Claude Design.